A developer maintaining a real-estate listing assistant notices that the oldest transcript files have vanished from the company's S3 bucket. She had been about to write a nightly cleanup script for them, and now suspects that someone deleted them by hand.

The setup file probably explains it. With customer-owned storage in Enterprise Frontier Safeguards (EFS, in beta) on Claude Platform, you create your bucket using a setup file from the Claude Console's **Connect storage** dialog, and that file includes lifecycle rules. The rules expire each kind of file after the number of days set for it.

Expiry covers Transcripts under `transcripts/` and Safety Case files under `review-cases/`, `review-summaries/`, and `review-notices/`. It also applies to the responses that her own team writes under `review-responses/`. She can skip the cleanup script and compare the missing files' age with the number of days set for Transcripts.